**The Invalid file name error in the Files API**

Invalid file name is a 400 error from the Files API. It signals that a file's name breaks a length rule or a character rule. The length must be 1–255 characters. The forbidden characters are `<`, `>`, `:`, `"`, `|`, `?`, `*`, `\`, `/` and Unicode characters 0–31. A name that breaks either rule triggers the error.